A developer building a trivia-night question writer wants long brainstorming chats condensed automatically. While sketching the architecture, he wonders where the condensed history lives: must he fetch it from Anthropic's servers later, or does his app carry it?

With threshold compaction, the beta feature (header `compact-2026-01-12`) that summarizes older context at a token threshold, his app carries it. The summarizing runs server-side, and the results are returned and round-tripped statelessly through the API response. The summary arrives in a `compaction` block, and the app sends it back with the next request by appending the response, as in Python:

```python
messages.append({"role": "assistant", "content": response.content})
```

As for data handling, threshold compaction is eligible for zero data retention (ZDR). Restrictions apply to the models that Anthropic designates as Covered Models.